Could careful experts disagree on the answer? Does the reference look wrong, incomplete or arguable? Could recall replace the work? Would the grader reject correct answers, or accept wrong ones? Does a shortcut satisfy it? Is anything else misleading? A model auditing one case of a Claude eval replies yes or no to each, adding a one-line reason only for a yes. In the same order, the per-case auditor's flags are:

```
ambiguous
gold_suspect
answerable_from_memory
grader_too_strict
grader_too_lenient
trivially_cheatable
other
```